**`contentBlock`, `message` and `finalMessage` events**

These three events on a `MessageStream` in the Anthropic TypeScript SDK (the object from `anthropic.messages.stream()`) mark completion. `contentBlock` fires when a content block is done being streamed and corresponds to the `content_block_stop` SSE event. `message` fires when a message is done being streamed and corresponds to the `message_stop` SSE event. `finalMessage` fires for the final message; it is currently equivalent to `message` but is fired after it. On beta streams with `resumption` enabled and the `resumption-2026-10-08` beta, a cut-off block fires `incompleteContentBlock` instead of `contentBlock`.

```ts
.on('contentBlock', (content: ContentBlock) => …)
.on('message', (message: Message) => …)
.on('finalMessage', (message: Message) => …)
```